Phase 2 of "How We Claude Code," a workshop sample in Anthropic's cwc-workshops GitHub repository, lives in the folder `phase-2-planning` and ships as a prompt only. Its file is `how-we-claude-code/phase-2-planning/PROMPT.MD`. The design explorations that this phase produces are left for users to generate: they run the prompt themselves to reproduce them. The workshop README says the same holds for phase 1, and that phase 3 is the fully built artifact. It also labels the sample as not maintained and not accepting contributions.